**Case study: one consultancy, two client organizations, and the Claude Tag API**

A consultancy administers Claude Tag for two clients, each with its own Claude Enterprise organization. The Claude Tag API is a beta open only to Claude Enterprise organizations, so both clients qualify. An engineer plans one script that switches between them.

*First idea: pass the client as a parameter.* No Claude Tag API request names an organization. Each request acts on the organization that owns the key, and the key has to belong to that organization as a whole. Switching clients therefore means switching keys.

*Second idea: switch with `anthropic-workspace-id`.* The API ignores that header, because nothing in Claude Tag belongs to a Claude Platform workspace. Claude Tag is a claude.ai product with no tie to the Claude Console, or to Claude Platform organizations, workspaces and API usage.

*Getting the keys.* The consultancy's Claude Console key is rejected as an option because Console keys don't work here. Each client's primary owner creates an Enterprise Admin API key in claude.ai under **Organization settings > API** (https://claude.ai/admin-settings/api-access).

*A mix-up in testing.* The engineer puts client A's Bundle ID, a value beginning with `capp_`, into the `{bundle_id}` position of a path while using client B's key. The answer is `404`, the same status that a nonexistent Bundle gets, since the Bundle belongs to another organization. That request has a second mistake too, and it stays hidden: a well-formed request receives the Bundle `404` even when it has other errors.

*Cleaning up.* Testing leaves an unwanted Bundle in client B's organization. The script can't remove it, because deleting a Claude Tag Bundle is done in claude.ai. The same holds for managing Claude Tag spend limits and for changing any Claude Tag setting outside the API's six.